Scott Stevenson, CEO and co-founder of the legal AI company Spellbook, said in Anthropic's case study, "I think it's the best time ever to be a lawyer." He based the view on lawyers he knows. By his account, a lot of his lawyer friends "were really not that happy with their jobs before AI" and would spend 10 hours a day copying and pasting documents. Now, he said, they tell a different story: "I actually love my job."